On the Claude API, Claude Opus 4.5 answers to two names. One is the dated model ID, and the other is a shorter alias:

- Model ID: `claude-opus-4-5-20251101`
- Alias: `claude-opus-4-5`

A request can carry either string to call the model. Claude Opus 4.5 is deprecated, with retirement set for January 22, 2027, and that date applies to the model regardless of which of the two names a request uses.